**Worked example in the payroll-prep timesheet intake reference**

The timesheet intake reference of the payroll-prep skill, in Anthropic's Small Business plugin, ends with a worked example about a sample company, Okonkwo Mechanical, for the week ending 3/15. Its intake report reads: "5 people, 214 hours readable, 1 shift with no clock-out (Marcus, Thursday), 1 new hire to confirm hours for (Dee, started 3/12)." The report gives the headcount, the total readable hours, the incomplete shift with person and day, and the mid-period new hire with a start date.